**Deploying a tunnel that was created without programmatic access**

Suppose a tunnel already exists in the Claude Console and nobody switched on **Set up programmatic access** when creating it. It can still be deployed with Docker Compose. You fetch its token and domain from the Console, create your own CA and server certificate, add the CA in the Console, write the proxy config and `docker-compose.yaml`, and start everything with `docker compose up -d`. No `setup` service is involved. For MCP tunnels on Claude Platform (research preview), this is the manual flow, which also serves local development and testing.